**Q: If a Claude Code hook blocks a prompt that has a secret in it, and I set `suppressOriginalPrompt`, the secret never gets saved anywhere, right?**

No. A blocking `UserPromptSubmit` hook in Claude Code isn't a way to keep a secret off disk. The hook rejects the prompt, and `"suppressOriginalPrompt": true` inside `hookSpecificOutput` removes the prompt text from the block message that the user sees. With or without that flag, the blocked prompt can still appear in local files, including the session transcript and your prompt history. If you want the text gone from the machine, you have to deal with those files separately by limiting what is stored or clearing Claude Code's local data.